**Q: My Go service never used thinking on the old model. Moving to Claude Sonnet 5.6, which effort level do I begin with?**

A: Begin at `low`, the suggested starting point for code that ran without thinking. Other code should start at `medium`, which is the default on Claude Sonnet 5.6.

The setting is `output_config.effort`, written `OutputConfig.Effort` in the Go and C# SDKs and `outputConfig.effort` in Java and PHP. In the request body it looks like this:

```json
{ "output_config": { "effort": "low" } }
```

Treat that as a first trial. A given level might not produce the same amount of thinking on Claude Sonnet 5.6 as on other models, so run several levels against your own tasks and compare both quality and cost.